`CheckQuality()` is a method of the `QualityMonitor` example class in the Zoom plugin for Claude's Windows Meeting SDK service-quality guide. It makes four calls on the meeting service. `GetVideoConnQuality` and `GetAudioConnQuality` are each called with `true` for the quality being sent and with `false` for the quality being received. The method then logs all four `ConnectionQuality` values. Screen share quality is not among its checks.

```cpp
// Check video quality
ConnectionQuality videoSend = m_meetingService->GetVideoConnQuality(true);
ConnectionQuality videoRecv = m_meetingService->GetVideoConnQuality(false);

// Check audio quality
ConnectionQuality audioSend = m_meetingService->GetAudioConnQuality(true);
ConnectionQuality audioRecv = m_meetingService->GetAudioConnQuality(false);
```